Oksana has joined a logistics company as its platform engineer and must script several administrative chores for the company's Claude organization: sorting staff into access groups, checking who may do what, and tracking add-ons and sign-ups. She cannot tell where in the Anthropic Python SDK these calls live.

They share one home. The methods for RBAC (role-based access control) groups, RBAC roles, plugins, plugin marketplaces and Academy enrollments are beta methods under `client.beta.organization`, where `client` is the SDK client. They call endpoints under `/v1/organizations/`. Each `list` method among them returns a `SyncPageCursor` of items, so Oksana meets the same return wrapper in all five areas. Below, `params` holds each method's keyword parameters.

```python
client.beta.organization.rbac_groups.list(**params)
client.beta.organization.rbac_roles.list(**params)
client.beta.organization.plugins.list(**params)
client.beta.organization.plugin_marketplaces.list(**params)
client.beta.organization.academy.enrollments.list(**params)
```